A travel planner's Java backend works with the beta message types of the Claude API, and its storage code expects a `BetaMessage`. The developer now shows itineraries as they are written and needs the finished reply as that same type. He has started on his own class for stitching the pieces together.

The Anthropic Java SDK already includes one: `BetaMessageAccumulator` accumulates a `BetaMessage` object. It is the beta counterpart of `MessageAccumulator`, the helper that records streaming events as they are processed and builds a `Message` similar to a non-streaming result.

Both are used in the same manner. With `MessageAccumulator`, the pattern is to call `create()`, pass each event to `accumulate(event)`, and call `message()` once the stream is consumed. Events are fed in through `Stream.peek()` for a synchronous stream or inside `subscribe()` for an asynchronous one. He follows that pattern with `BetaMessageAccumulator` and gets a `BetaMessage`.